When a Zoom bot's join call fails, only some errors deserve another attempt. The partner-built Zoom plugin's Linux Meeting SDK example gives up on `SDKERR_WRONG_USAGE`, `SDKERR_INVALID_PARAMETER` and `SDKERR_MODULE_LOAD_FAILED`, which it classes as configuration errors. It tries again on `SDKERR_NETWORK_ERROR` and `SDKERR_SERVICE_FAILED`, which it classes as network or server issues, and it also retries errors it doesn't recognize. The function that makes this call is `shouldRetryJoin`.

```cpp
SDKError err = meetingService->Join(joinParam);
if (err != SDKERR_SUCCESS) {
    if (shouldRetryJoin(err)) {
        // sleep join_retry_interval_ms and retry if attempts remain
    }
}
```